**Network admin here. We already have rules on Claude's domains. Does the Chrome extension send its conversations somewhere else that bypasses them?**

It doesn't. Claude in Chrome sends its chat traffic through your existing Claude endpoints: `claude.ai`, `api.anthropic.com`, and `platform.claude.com`. Whatever network controls your Team or Enterprise organization has set on those three endpoints apply to the extension's chat traffic as well. Chat isn't the extension's only connection, though. Claude in Chrome also connects to `wss://bridge.claudeusercontent.com`, the bridge endpoint that Claude Desktop uses, and to standard telemetry services. If your network environment is restrictive, allow those connections too.